**Q: What should I back up from a Claude Enterprise MCP tunnel on Docker Compose, and is a one-time copy enough?**

Keep an encrypted backup of the `data/` directory in the deployment directory, and renew it after each new certificate authority (CA) or token. A one-time copy isn't enough.

The directory contains the TLS key for the proxy's server certificate and the connect token. It also contains the CA key, unless you chose to use your own server certificate, which keeps the CA key out of the deployment.

Protect the live directory as well as the backup. Apply your file-permission controls and your encryption-at-rest controls to `data/`. When you decide who may use Docker on the host, treat access to Docker as root access.